# Planning one maintenance window for two configuration changes

A team runs three self-hosted Claude Managed Agents servers on Kubernetes, and one of them is still on an earlier release. The team wants to send telemetry to its OpenTelemetry collector and to stop the model reply records, which link each model reply to a session and its people.

**Logs.** Kubernetes already collects the log, because the server writes it to standard error. To send log lines to the collector as well, the team adds this variable:

```bash
OTEL_LOGS_EXPORTER=otlp
```

The exported lines can identify people. Output to standard error continues, since the export is an addition.

**Traces and metrics.** None have been recorded so far. They begin when the team turns them on with the standard OpenTelemetry environment variables, and they go only where those variables point. Exposing metrics through a Prometheus endpoint is another option. The server keeps no log files and stores no traces or metrics, so the team sets retention in its log pipeline, collector, and tracing backend.

**Reply records.** Setting `store.model_request_retention_days` to `0` stops the records. The older server constrains the order here, because an earlier release fails to start with the setting. The plan therefore upgrades all three servers to the latest release, then applies the setting, then restarts the servers.

**After the window.** The existing records are permanently deleted from the database, usually within 2 hours of the last restart, so they may still be present right after the servers come back. Database backups keep their copies. From then on, the server can't find the session behind a reply.